**Must I install the SDK or the `ant` CLI just to manage vaults and skills on self-hosted Claude Managed Agents?**

No installation is needed for that. The server's console, a webpage served at the same address as its API, lets you manage credential vaults, skills, memory stores, and environments, and also create agents and run sessions, with no SDK, no CLI, and no code. Your role still applies; creating environments, for example, is an administrator's job.

The browser isn't the only route, either. When you want the work scripted, your code or the `ant` CLI can do the same things by calling the API on the self-hosted server.